The owner of a small architecture firm runs her staff's Claude subscription on a Team plan. In the second week of December 2026, a designer asks when the agent that picks up tasks from email and calendars will appear for them. Her business partner would prefer not to have it at all.

Anthropic's December 10, 2026 announcement about Claude Duet, its proactive agent, gave Team plans their own date: Claude Duet turns on December 17, 2026. The owner has two alternatives to that date. She can turn Claude Duet on sooner, which would suit the designer, or she can keep it off, as her partner wants. Anthropic gave both choices to Team owners. Availability on Team plans, as on other plans, excludes the EEA, the UK, and Switzerland.